**Q: Aren't dictation and voice mode just two names for the same thing in the Claude apps? I talk either way.**

They're separate features, and the difference is whether Claude talks back. Dictation turns your speech into text, which lets you write a prompt by saying it instead of typing it. It is a way of entering text.

Voice mode is a complete two-way spoken conversation: you talk to Claude, and Claude answers out loud. In the mobile app, its icon is the sound wave symbol beside the microphone icon in the text input field.

Pick dictation when you only want to skip the keyboard, and voice mode when you also want to hear the reply.